**Q: I'm sure I added a marketplace named `_internal` to Claude Code once and it said it worked. Now the same add is refused. Surely that name is valid?**

Your memory may be right, but the name isn't valid. Before v2.1.295, Claude Code reported adding a marketplace named `_internal` as successful. From v2.1.295, it refuses the add, registers nothing, and shows `Cannot add marketplace "_internal": Claude Code cannot install plugins from a marketplace with this name`.

A marketplace's name is the part after `@` in a plugin id like `my-plugin@my-marketplace`, and each part must start with a letter or digit, which `_internal` doesn't. Change `name` in `marketplace.json` to something like `internal-tools` and add it again, or ask the marketplace's owner to make that change.